Whether to quote a job that the intake form recommends against is left to the estimator. Claude continues only on the estimator's word, and the quote's assumptions then state that it went ahead. The skill describes the value as "a recommendation, not a decision." This is how quote-build, the make-to-order pricing skill in Anthropic's Claude for Manufacturing plugin, handles an intake form whose `recommendation` field reads `no_bid`.